Before moving a parts-catalog agent onto the warehouse's own machines, an auto-parts distributor wants a checklist of what will break. The agent currently runs in containers that Anthropic provides.

In Claude Managed Agents (beta) terms, this is a switch from a cloud environment to a self-hosted sandbox, where a worker program that you run executes tool calls. Four cloud environment features stop working:

- **`file` and `github_repository` session resources.** You stage input files and mount the GitHub repository yourself.
- **Repository skill discovery.** It is not offered in a self-hosted sandbox.
- **Environment variable credentials in vaults.** These are a cloud environment feature.
- **Preinstalled runtimes and packages.** The sandbox has only what your worker provides.

The distributor should check the agent against each item. A cloud environment remains the default choice unless tools must run on infrastructure the company controls.